**Logging specification for refusal and retry pairs (fallback credit)**

This specification covers a Python service that redeems fallback credit tokens. A token comes from a refused Claude request and is sent with the retry on another model. The feature is in beta under `fallback-credit-2026-07-01`.

**1. Record four values per pair.** Store the refused body, the retry body, and the `anthropic-beta` header of each.

**2. Compare parsed JSON, not raw text.** The API's match ignores key order and whitespace, so a text diff would flag differences that can't be the cause of a mismatch.

```python
import json

def changed_keys(refused_raw: str, retry_raw: str) -> set[str]:
    a, b = json.loads(refused_raw), json.loads(retry_raw)
    return {k for k in a.keys() | b.keys() if a.get(k) != b.get(k)}
```

Some changes, such as the model, are intended. Review the rest.

**3. Keep both request IDs.** A support ticket about fallback credit should give the request ID of the refusal and that of the retry.

**4. Label which credentials sent each request.** On Amazon Bedrock and on Claude Models on Google Cloud (Google managed), workspaces don't exist and the token is bound to the caller identity. There, a retry from a different account gets the 400 wrong-organization error with `this account` as its closing words, and the label shows whether both requests used the same credentials, as they must.

**5. Tag diagnostic calls.** Engineers may send a token with `mode: "best_effort"` in a test to read `reason` from the response. Log that `reason`, and mark the call as a test, since it appears on the bill.